Ines teaches programming and has a Claude Code mod that gives feedback on exercises. Each call starts its user message with the same cached grading rubric, but she also writes the student's name into the instructions for a personal touch. Every new student misses the cache.

The order of the fields in `$.model.complete` explains it. In the cached prefix, which is the start of the request up to the breakpoint, `system` comes before `prompt`. A breakpoint in `prompt` covers `system` too, so a call with a different `system` misses the cache even when the rubric is unchanged.

Ines keeps `system` identical and moves the name after the breakpoint (block arrays need Claude Code v2.1.292 or later):

```javascript
const r = await $.model.complete({
  model: 'haiku',
  system: 'You give feedback on programming exercises.',
  prompt: [{ text: RUBRIC, cache: true }, { text: studentName + ': ' + e.args }],
})
```

`RUBRIC` and `studentName` are her own strings.